**Glossary: five terms used when building an eval with `/claude-api build-eval`**

`/claude-api build-eval` is a command of the `claude-api` skill that builds an eval for an application powered by Claude. The following terms come up during a session.

**Eval.** A measurement of whether the app is working, made of three parts: a set of input examples, a way to run the app against each input, and a way to grade each output.

**Runner.** The part that feeds each input to the app. It is usually a plain Python script. A command-line tool, a pytest suite or whatever else suits the project's stack serves equally well.

**Grading method.** The way each output is judged. Together with the inputs, it is one of the two things that the user must explicitly approve before work continues.

**`AskUserQuestion`.** The tool through which decisions are put to the user as multiple-choice questions. A single call holds as many as four related questions, and each question offers between two and four concrete options. An "Other" choice is not written by hand, since the tool adds a free-text one automatically. The tool may be unavailable in headless runs.

**`report.html`.** The report that accompanies the eval. Individual cases, prompts and per-case scores are read there. The chat carries the file's path and a one-line headline instead, and mentions one or two specific cases only when there is a reason to look at them first.